**Q: I follow my Claude Code session from my phone through Remote Control. If I run `/branch` in the terminal, will the phone disconnect or get stuck on the old conversation?**

Neither happens. The Remote Control connection, which links a phone or browser to your Claude Code session, stays connected after `/branch`. The command copies the transcript and switches the running Claude Code process to write to the copy, and a connected phone or browser follows you into that branch. New messages keep arriving on the device from the branch you're now working in. The original session is left unchanged on disk and remains in the session picker if you want to return to it with `/resume`.